**One set of environments across phone, browser, and terminal**

A developer might launch a Claude Code cloud session from claude.ai/code in the morning, from the Claude mobile app later, and from a terminal with this command in the evening:

```text
claude --cloud
```

All three draw on the same cloud environments, which hold network, variable, and setup configuration. So do the Desktop app, cloud scheduled tasks, and Claude Tag. Routing to a self-hosted environment is likewise possible from each of those six starting points.